# Handover memo: moving a Claude Platform on AWS caller from Ruby to Rust

Our Ruby service calls Claude Platform on AWS through the beta SDK client, and the Rust rewrite will replace it. This memo records what changes.

**Dependencies.** The Ruby side was installed with `gem install anthropic aws-sdk-core` and uses `Anthropic::AWSClient`. Rust uses `aws::Client` and needs two commands:

```bash
cargo add anthropic --features aws
cargo add tokio --features macros,rt-multi-thread
```

**Static AWS keys.** When searching the Ruby code for the secret key, look for `aws_secret_access_key`. Ruby uses that name where Python uses `aws_secret_key`, so a search for the Python spelling finds nothing. Rust expresses the access key and secret key pair as `Auth::provider()` together with `aws_credential_types::Credentials`, and requests are signed with AWS Signature Version 4 (SigV4).

**Other ways to authenticate in Rust.** `Auth::ApiKey` supplies an API key, which travels in an `Authorization: Bearer` header. `Auth::Profile` selects a named AWS profile for SigV4.

**Region.** Rust sets it with `.region()`. When no region is set on the client, both languages read `AWS_REGION` and only then fall back to `AWS_DEFAULT_REGION`. All SDKs other than Java try that second variable in this order. Our hosts export only `AWS_DEFAULT_REGION`, which will keep working until someone adds `AWS_REGION` or an explicit region, either of which takes priority.

**One extra lookup.** Rust, like TypeScript, goes on to check the AWS config file if the environment gives no region. A Rust build may therefore find a region on a laptop where the Ruby build found none. The neighbouring Java team has different rules again: their SDK reads the environment only through `AwsBackend.fromEnv()`, which follows the default AWS Region provider chain, including the config file and EC2 instance metadata.